A pricing lead has sat through three analytics rollouts in her career. Each promised that non-technical staff could pull their own numbers, and each time she ended up messaging an analyst anyway. She doubts that a fourth attempt will differ.

Jen Huhn, monetization PM at the AI-powered video editing platform Descript, had never seen that promise kept before either. In Anthropic's Claude Tag guide for startups (November 13, 2026), she said:

"The promise of business intelligence has always been self-serve for business users. I’d never seen it actually realized until we had Claude Tag set up with immense context for our data."

Claude Tag is Claude working in Slack, connected to a team's tools. Huhn's claim carries a condition, which is the "immense context." At Descript, answers are grounded in the company's dbt models, and the data team spends its own time partly on building the context that makes self-serve work.